**Log limits, restarts and privileges in the MCP tunnel containers**

Logs rotate at `max-size: "10m"` with `max-file: "3"`, the stop grace period is 30 seconds (`stop_grace_period: 30s`), and the restart policy is `restart: unless-stopped`. On the security side, images are pinned by SHA-256 digest, `user: "65532:65532"` avoids root, `read_only: true` locks the filesystem, `no-new-privileges:true` under `security_opt` blocks escalation, and `ALL` under `cap_drop` removes every capability. The reference compose file for MCP tunnels on Claude Platform (research preview), which you adapt to your own security requirements, applies these values to `cloudflared` and `mcp-proxy`.